**The skill pulls eight quarters of revenue, so the growth chart in my S&P Global earnings preview ought to have eight bars, shouldn't it?**

It should have four. In the `earnings-preview-single` skill, Figure 3 charts revenue growth y/y %, which compares a quarter with the same quarter a year earlier. The chart includes only quarters where both the current and the year-ago data exist, typically the most recent 4 of the 8 quarters fetched. Claude is told not to include quarters where the growth rate cannot be computed, and the skill states that "the chart should have 4 bars, not 8."